**`placement: 'full'` in `$.ui.open` (Claude Code mods)**

`placement` is an optional field of `$.ui.open`, the JavaScript call that opens a pane from a Claude Code mod. Setting it to `'full'` asks for the whole terminal and keyboard focus in fullscreen rendering. Two conditions apply to the `'full'` value. Claude Code must be v2.1.334 or later, and the call must be made in response to the user's command, prompt, or button press.

```javascript
on('command.run', { command: 'hello-tabs' }, async ($) => {
  await $.ui.open({ id: 'hello-tabs', placement: 'full' })
  return {}
})
```